How close is this member to their cap right now? A Claude Enterprise admin reviewing a request for a higher limit can usually answer that from the request itself. While the request awaits action, the Spend Limits API normally attaches live figures for the member's effective spend limit and their spend so far this period. If those figures could not be computed, the field holding them might be `null`. That field is `spend_summary`.